Marisol runs a small dog-grooming business, and every spring she faces the same three worries: how much it will cost to file her taxes, whether she will get money back, and which papers she has to dig out of the drawer before she can begin. She already uses Claude and wonders whether it can help with these questions.

The Claude marketplace lists a plugin called TaxAct at claude.com/marketplace/plugins/taxact. Its listing describes the plugin this way: "Compare filing costs, estimate your refund, and check what documents you need." Those three functions line up with Marisol's three worries: the price of filing, the likely refund, and the paperwork.

To get it, she opens the TaxAct listing page and selects the "Add to Claude" button, which opens in a new tab.